**`error.details.error_code` in Create External Storage responses**

`error.details.error_code` is the field of the response body where the Claude API's Create External Storage endpoint, `POST /v1/organizations/external_storage`, puts its endpoint-specific error code. This beta endpoint, which needs `efs-2026-10-01` in the `anthropic-beta` header, registers a bucket in the organization's own cloud account. Values that can appear in the field include `grant_required`, `unsupported_region` and `storage_already_registered`. These codes are not the only possible failures: like any method of the Claude API, the endpoint can also return the general HTTP errors.